A fitness coach has streamed workouts for months and now wants one particular session on her own computer. She also cannot remember which other videos she has stored with her streaming service.

If that service is Restream, its plugin for Claude includes three tools for recordings and stored files:

```
list_user_recordings
get_recording_download_url
list_user_storage_files
```

The names separate two collections. `list_user_recordings` lists the user's recordings, where she would look for the session, and `get_recording_download_url` gets the URL for downloading a recording. `list_user_storage_files` lists the user's storage files, which speaks to her second question.

Both collections matter for another feature too. The Restream listing in the Claude marketplace names event recordings and stored videos, along with public video URLs, as material the plugin can turn into shareable clips.